**I'm drafting an email to Anthropic about a Safety Case. Should I paste in the conversation so they have context, or have they already read it?**

Neither. Send your message to your Anthropic account team, which is the contact for Safety Cases in Enterprise Frontier Safeguards (beta), and quote the Safety Case's ID so that Anthropic can find the right one. You don't need to quote or provide a Transcript.

They haven't read the conversation either. Enterprise Frontier Safeguards requires Anthropic Human Review to be off, and without it the people at Anthropic who handle a Safety Case can't read your Transcripts. They see limited details, such as the ID, the category, and any proposed action.